**Q: We use Claude through Google Cloud, the Anthropic managed option. What does a file download look like there, and where do the project and workspace go?**

Both go in the URL path, and you authenticate with a gcloud access token sent as a bearer token. The Download File call of the beta Files API on Google Cloud (Anthropic managed) is:

```bash
curl https://claude.googleapis.com/v1/projects/$ANTHROPIC_GOOGLE_CLOUD_PROJECT/locations/global/workspaces/$ANTHROPIC_GOOGLE_CLOUD_WORKSPACE_ID/invoke/v1/files/$FILE_ID/content \
    -H 'anthropic-version: 2026-10-21' \
    -H "Authorization: Bearer $(gcloud auth application-default print-access-token)"
```

The host is `claude.googleapis.com`. The project follows `projects/`, the location is `global`, and the workspace ID follows `workspaces/`. After `invoke` comes the usual `/v1/files/{file_id}/content` path, with `$FILE_ID` holding the ID of the File.